A team lead at a telehealth startup is onboarding three junior engineers to a Windows desktop app that hosts Zoom calls. He wants one short recipe that they can reuse for any ticket.

The architecture guide in the Zoom plugin for Claude, part of Anthropic's knowledge-work-plugins repository, supplies one. It says every Zoom Windows Meeting SDK feature follows a 3-step pattern:

1. Get the controller or helper, the object that operates the feature (singleton pattern).
2. Implement the event listener interface, whose callbacks react to the feature's events (observer pattern).
3. Register the listener and call the controller's methods.

For audio, the three steps look like this:

```cpp
IMeetingAudioController* audioCtrl = meetingService->GetMeetingAudioController();

class MyAudioListener : public IMeetingAudioCtrlEvent {
    // ... implement all pure virtual methods
};

audioCtrl->SetEvent(new MyAudioListener());
audioCtrl->MuteAudio(userId, true);
```

Because the guide says the steps hold for every feature, he can hand out the same checklist for each ticket.